An engineer building an interactive fiction studio is filling in a model picker. The studio calls Claude Models on Google Cloud (Google managed), and he needs the exact strings for the Fable and Mythos families, plus a sense of which entries every project can count on.

The Agent Platform API model IDs for Claude Fable 5.2, Claude Fable 5.1 and Claude Fable 5 are `claude-fable-5-2`, `claude-fable-5-1` and `claude-fable-5`. Claude Mythos 5.2, Claude Mythos 5.1 and Claude Mythos 5 use `claude-mythos-5-2`, `claude-mythos-5-1` and `claude-mythos-5`. All three of those Mythos models have limited availability, so his picker should not treat them as generally available.

Claude Mythos Preview is a separate case. It is a research preview, described under Project Glasswing, and the Google managed offering makes it available to invited customers. Unless the studio has an invitation, that entry stays out of the picker.